A hotel manager, Lucía, has pasted her department budgets and actual spending into a chat with Claude. Rows of numbers are hard to discuss with her department heads, and she wants something visual they can look at together.

The Zebra BI plugin for Claude has a skill for this, `chart-from-data`. It shows business figures as an interactive IBCS-style Zebra BI chart or table, and it does so with the `render_visual` tool. The skill is meant for presenting findings from business data such as sales, costs, budgets or KPIs (key performance indicators), so Lucía's budget comparison falls within its purpose. With the plugin added to Claude, her figures can appear as a chart or as a table, and either one is interactive.